**When an SDK helper conflicts with Claude async tools**

A convenience helper that flags errors for you can produce the wrong block in an async-tools program, where slow calls are answered first as running and completed later. If the helper adds `is_error`, the block can no longer carry a state such as `"running"`. The fix is to construct the `tool_result` yourself. The underlying Messages API rule is that a single block never has both `status` and `is_error`; Rust's `error_result()` is one helper it affects.